**"Surely Delete file wipes every copy?"**

*A colleague told me that once the Compliance API's Delete file call succeeds, the file is gone everywhere in Claude Enterprise, including the cloud session where Claude was working on it. True?*

Your colleague is mistaken about the session. A chat can continue in a session in the cloud, and that session can hold its own copy of the file. Delete file leaves that copy alone. The way to reach it is through the chat: deleting the chat also deletes the sessions that were started for it. That cleanup goes only one level deep. If one of those sessions started further sessions, those further sessions are not deleted along with the chat.